Priya works on a backend team whose projects all live on Google Cloud. Her manager has asked her to add Claude to an internal app, and she has spent an afternoon piecing together forum posts about where to begin. She would prefer one structured course that matches her platform.

Claude Academy, at academy.claude.com, has one: "Claude with Google Cloud's Vertex AI". The course teaches how to reach Claude through Vertex AI and how to build with it there. For Priya, the first stop is the opening module, "Accessing Claude with the API", whose second lesson is titled "Vertex AI Setup". It comes right after "Accessing the API" and just before "Making a request", so she handles setup before learning to send anything to Claude.